"Unassigned" is a section of the cohort summary template used by `/semester-handoff`, the end-of-semester skill in the legal-clinic plugin of Anthropic's claude-for-legal repository. It lists cases whose incoming student is still marked "TBD", and the professor assigns those cases before the next semester. The section that follows it, "Deadlines within 30 days of semester start", is pulled from the clinic's `deadlines.yaml` file and shows the cases the new cohort must work on right away.